**Onboarding memo: writing the run policy for our lease-review agent**

Welcome to the team. Your first task is the system prompt for our agent on Claude Managed Agents (beta, header `managed-agents-2026-04-01`). The agent uses the `multiagent_20261001` type, which Amazon Bedrock doesn't offer, with dynamic workflows enabled. That lets it start a workflow run: a program the agent writes, which the server executes in the background to run many agents and combine their results.

Begin with the threshold. Every agent in a run consumes tokens, so the prompt should name the jobs that deserve a run and the small ones the agent does alone. Anthropic's contract-review prompt is a good pattern: start a parallel run when asked for more than a few contracts, and review one or two without a run.

Next, describe the shape of the run in plain sentences:

```text
In a run, use one agent per lease. Then have a second agent review every lease,
not only the ones where the first agent found something, and look for what the
first agent missed. Anything that fails the review gets redone and reviewed again.
One agent failing must not fail the run. If an agent fails to read a lease, list
that lease as not covered. When the run ends, tell me which leases weren't covered.
Give the run a one-hour time limit.
```

Those lines cover the division of work, the handling of a failed agent, and the duration.

You may be asked to add a line telling the agent to describe its phases and agent counts and then wait for a go-ahead. You can write it, but nothing enforces it, because no approval step exists before a run starts. The agent determines when to begin one, and the prompt only guides that choice.

To test, create a session as you would for any agent and describe the work in a `user.message`. That message can also request a run directly.